Anthropic regains the ability to decrypt a Claude Platform workspace's protected data only when you turn the workspace's key back on or give Anthropic access to it again. Until one of those happens, content encrypted under a revoked or disabled key that has stopped working stays undecryptable to Anthropic. This control comes from using a customer-managed key (CMEK), which lives in your AWS KMS, Google Cloud KMS, or Azure Key Vault. Enterprise Frontier Safeguards, one of the routes to CMEK, is in beta.